**Q: I've run early-user programs before, and the admin ate my week. Which parts can Claude Cowork take over at the MVP stage?**

According to Anthropic's "The Founder's Playbook: Building an AI-Native Startup," Claude Cowork can handle the important but tedious logistics: building and maintaining user contact lists, running outreach sequences, scheduling feedback sessions, triaging bug reports and tracking iteration cycles. The same MCP integrations that managed discovery logistics in the guide's earlier Idea stage apply here.

Cowork can also write a weekly synthesis of what has come in, and the guide specifies an order for using it. Review the synthesis yourself first. After that, you can ask Claude to analyze the information and catch any significant points you may have overlooked.